A user who wants Claude to retrieve data securely from federated data sources can find a plugin for that purpose in the Claude marketplace on claude.com. According to the plugin's listing, Claude reaches the data by way of an MCP server that provides it with a read-only SQL tool and lets it run analytical queries across Starburst catalogs. That server is the Starburst MCP server, and the plugin is listed under the name Starburst.